**Enforce verdicts** is the Inference hooks control that an Owner of a Claude Enterprise organization can switch back on whenever they choose after the circuit breaker trips. The breaker stops enforcement when the AI security server, which returns allow or deny verdicts, fails on a sustained basis. Anthropic normally follows a trip with automatic recovery checks against that server, but configuration changes made by an Owner stop those checks.